`global.anthropic.claude-haiku-5-5` and `anthropic.claude-haiku-5-5` are the two Amazon Bedrock IDs for Claude Haiku 5.5, one for each endpoint. The first belongs to `bedrock-runtime`, where it replaces the Claude Haiku 4.5 ID `global.anthropic.claude-haiku-4-5-20251001-v1:0`. The second belongs to `bedrock-mantle`, where it replaces `anthropic.claude-haiku-4-5`. On `bedrock-runtime`, a regional prefix can stand in for `global.`, and this holds for Claude Haiku 4.5 as well as Claude Haiku 5.5.